**We're on Zoom's Free tier, so I figured API access is off the table until we pay. Right?**

That is mistaken. The Free tier has API access, with lower rate limits, according to the `build-zoom-rest-api-app` skill in the partner-built Zoom plugin for Claude (anthropics/knowledge-work-plugins).

The skill names four prerequisites for using the Zoom REST API:

1. A Zoom account.
2. An app registered on the Zoom App Marketplace (`https://marketplace.zoom.us/`).
3. OAuth credentials, either Server-to-Server OAuth or User OAuth.
4. The appropriate scopes, meaning the permissions granted to the app, for the endpoints you plan to call.

For implementing the complete OAuth flow, it points to the separate `zoom-oauth` skill.